Ten hours of manual spreadsheet work for a client report became 20 minutes at one agency, according to Anthropic's case study on Supermetrics. Most of the remaining time, 17 minutes, is spent placing the finished data in the client's Google Sheet. The same agency made annual media plans standard practice once Claude could pull historical cross-channel results straight into its templates. These results came from the Supermetrics Claude connector at Layer, a Norwegian agency of 25 people.